**Q: With `skillScanningEnabled` on in Claude Desktop on 3P, has every skill and plugin on a device been scanned?**

No. In Claude Desktop on 3P (third-party mode), the scan runs on skills and plugins that a user creates or uploads, before they can be used. The app does not scan:

- plugins from marketplaces
- anything saved before you turned the key on
- files changed any other way, such as by a Code session
- skills in `.claude/skills` folders
- files named as PDFs, Office files, databases, lock files or most media types
- most programs and archives, and files such as `.docm`

Files in that last group bring a caution. For what the app does scan, how well it catches unsafe items depends on your model.